An `mcp_tool_use` block left waiting in a Claude Messages API `tool_use` response adds a requirement to the follow-up request: send the same `mcp_servers` as before. A `container` in the response adds another: send its ID back, as with container reuse in the code execution tool. Both come on top of the usual follow-up to a mixed response of client and server tool calls, which consists of the unchanged assistant `content`, a user message of only `tool_result` blocks, and the same `tools`.